**I allowed a site permanently in Claude Code's sandbox by mistake. Do I need to restart after removing the rule?**

No restart is needed in foreground sessions. Since Claude Code 2.1.353, a sandbox site's "always allow" ends as soon as you delete its rule in `/permissions`.

That version brought three more related changes:

- `/background` asks first when a running sandboxed command would lose its network access.
- Claude Code asks for approval when a gateway's managed settings turn on `sandbox.autoAllowBashIfSandboxed`.
- The new shortcut `ctrl+x d` denies a blocked site or command and goes on to the next prompt.